**Parallel tool use, defined**

On Claude Platform, the term parallel tool use names the case in which one response from Claude contains calls to several tools. A tool call is represented by a `tool_use` block, which the application reads, and its answer is formatted as a `tool_result` block. What makes the use parallel is that the calls share a single response. For example, a Messages API application that declares two tools named `list_packages` and `run_tests` is dealing with parallel tool use when both are called in the same reply.